A language tutor wants a clip of herself simply talking to camera, with nothing in her hands. Having heard that extra photos improve results, she starts gathering more.

Her case is one where they don't help. The QuickDesign skill, from the anthropics/claude-plugins-community repository, lists three situations for skipping multiple reference images with nano-banana-2 or Seedance 2.0 R2V (reference-to-video).

The first is a pure talking-head with no prop: only the avatar selfie is passed, as `@Image1`, because additional references add noise. The second is a generic brand mood reference, since the model anchors on every reference instead of treating it as inspiration. The third is having only one good photo of the subject, where tiny, blurry or partial-body photos shouldn't be added as filler; the skill's phrase is "Quality over quantity."

The tutor passes a single `--reference-image` with her selfie and describes the action in the prompt.